Closing an approved issue in the Claude Cookbooks repository can be done two ways with the GitHub CLI, by giving a reason or by leaving a comment (`$ARGUMENTS` is the issue number):

```bash
gh issue close $ARGUMENTS --repo anthropics/claude-cookbooks --reason "not planned"
gh issue close $ARGUMENTS --repo anthropics/claude-cookbooks --comment "Closing because..."
```

Posting a reply uses `gh issue comment` with `--body`, and labeling uses `gh issue edit` with `--add-label "label1,label2"`, both carrying the same `--repo` flag. Claude runs these only after user approval, in the last step of the review-issue command in anthropics/claude-cookbooks.